# Questions and answers on Claude directory statuses

These questions concern the developer portal where plugin bundles and MCP connectors submitted to the Claude directory are tracked.

**Where do I see how my plugin bundle is doing?**
Go to **Submissions** in the portal and open the plugin. Its status is beside its name, and the card underneath describes what comes next.

**Which statuses can a plugin bundle have?**
Draft, Scanning, Needs changes, In review, Approved, Published, Not live yet, Delisted or Withdrawn.

**My plugin says Draft. Has Anthropic seen it?**
No. A draft hasn't been sent yet. Select **Continue submission** to carry on.

**What should I do about a plugin marked Withdrawn?**
No action is expected from you or from Anthropic. Nothing is under review and nothing is listed.

**Does a person review every MCP connector?**
No. Each connector submission is scanned automatically, and only some also get a review from a person. By default Anthropic approves the submission as a Community connector, the label a published connector carries by default, and you then publish it.

**Can the automatic scan turn a connector down?**
Yes. A request for changes or a declined listing can come from the scan or from a person.

**How do I find out why my connector shows Changes requested or Not approved?**
Select **View feedback** to read what Anthropic wrote. With Changes requested, you address the note and resubmit. With Not approved, the notes explain why, and you can edit the listing and resubmit.